`message_start` is the opening event of the Claude API's raw Server-Sent Events stream, the format returned to clients that stream over HTTP without an SDK. It fires once, at the beginning. Its data contains a `message` object with the message metadata, such as the message id:

```
event: message_start
data: {"type":"message_start","message":{"id":"msg_...","type":"message",...}}
```

The nested object has its own `type` field with the value `message`.